A data analyst is handed a redesign proposal claiming that one subagent always follows another and that a third consumes far more tokens. Before trusting those claims, she asks where such numbers should come from and whether anyone can check them.

The single loop plan in the support-desk example of Anthropic's single-agent-loop-kit repository names its inputs. In the "as-tool" example run, audited 2026-10-09, the traffic and token numbers behind the per-agent verdicts came from the example's recorded traces, `traces/traces.jsonl`, run through the script `coupling_map.py`. Those traces cover 200 traces and 322 subagent calls from 2026-09-01 to 2026-09-02. The backing record for the verdicts is `single-loop/inventory.tsv`.

That is how the plan could cite figures such as shipping following orders in 96 of 96 traces with shipping, or diagnostics reading about 31,200 median input tokens per call.